At a university research office on Claude Enterprise, some staff groups were created by the campus identity provider, the system that manages logins. Administrator Hannah wants to slip a visiting researcher into one of those groups with a quick API call.

That call is not an option for such a group. In the Claude API, RBAC Groups provisioned by an identity provider have the source type `"scim"`, and their membership cannot be modified via the API. The Add RBAC Group Member endpoint (`POST /v1/organizations/rbac_groups/{rbac_group_id}/members`) therefore cannot add the researcher, or any other User, to a `"scim"` group. Hannah should reserve the endpoint for RBAC Groups that the identity provider did not provision, and any automation she writes should skip the provisioned ones.